AI Fluency for Scientists (beta), a Claude Academy course, teaches that AIs tend to give generic answers unless they have context about the user's work. Its part titled "Give AI the context and goals it needs" shows what an AI must know to be helpful and how to make that context persist between sessions. Learners finish it with an AI that already knows their research, methods and goals, plus five experiments to try with it.